`client.beta.organization.rbac_roles` is the Python SDK namespace for the three Admin API reads on Claude Enterprise custom roles, all requiring `read:members`. Its `list` method calls `GET /v1/organizations/rbac_roles`, `retrieve` calls `GET /v1/organizations/rbac_roles/{rbac_role_id}`, and `permissions.list` calls `GET /v1/organizations/rbac_roles/{rbac_role_id}/permissions`.

```python
import anthropic

client = anthropic.Anthropic()
role_id = "rbac_role_01CdEfGhIjKlMnOpQrStUv"

roles = client.beta.organization.rbac_roles.list(limit=20)
role = client.beta.organization.rbac_roles.retrieve(role_id)
permissions = client.beta.organization.rbac_roles.permissions.list(role_id, limit=20)
```

The role ID is a positional argument in the last two calls.